After a machine goes down, evidence about the cause sits in several places: sensor data from the window before the failure, photos of what technicians can see, and the asset's maintenance history with the free-text close-out notes that technicians actually wrote. In the Claude for Manufacturing plugin on claude.com, the skill that reads these inputs, among others, is named breakdown-diagnosis.